The proposed edit to a beekeeping advice bot's prompt contains one real rule, which is to ask for the keeper's climate before giving winter feeding advice. It also carries two extra sentences: "Be careful." and "Think step by step." They look harmless, and the developer is inclined to let them through.

In eval hill-climbing on a Claude-powered app (apply a change, re-score on a fixed eval, repeat), a de-fluff pass comes before the change is applied. It cuts anything that is a platitude, a restatement of default behavior, or advice with no operational content. Those two sentences are typical examples, so they go and the climate rule stays. The pass happens in every round, including rounds where the extras seem minor, because fluff accumulates one reasonable-sounding sentence at a time.